SK Telecom's in-call assistance, which gives customer service agents document search and answers in real time, runs on Claude in Amazon Bedrock. According to Anthropic's case study on SK Telecom, the quality rating that human agents gave to large language model (LLM) responses in this in-call assistance increased by 34% with Claude. The rating came from the human agents themselves.